**Code review: an invite report for a Claude Enterprise organization**

A teammate submitted this curl call to the Claude API's beta List Invites endpoint (`GET /v1/organizations/invites`). It is meant to list invites for a few roles in a Claude Enterprise organization.

```bash
curl -G https://api.anthropic.com/v1/organizations/invites \
    -d 'roles[]=admin' \
    -d 'roles[]=billing' \
    -d 'limit=5000' \
    -H 'anthropic-version: 2026-10-21' \
    -H "Authorization: Bearer $ANTHROPIC_API_KEY"
```

**Role values: change requested.** The values that `roles[]` accepts depend on the organization type. `admin` and `billing` belong to the Console and API organization list, which is `user`, `developer`, `billing`, `admin` and `claude_code_user`. Claude Enterprise organizations accept a different set: `user`, `owner`, `primary_owner`, `membership_admin` and `managed`.

**Repeated parameter: approved.** Sending `roles[]` more than once is the intended usage. Values are OR'ed, so the response holds invites whose `role` equals any one of them.

**Page size: change requested.** `limit` is the number of invites per page, and its range is `1` to `1000`, which puts `5000` above the maximum. Dropping the parameter would give the default of `20`, so set it explicitly for larger pages.

**Headers: approved.** `anthropic-version` is optional on this endpoint. Both `anthropic-version: 2026-10-21` and the `Authorization: Bearer $ANTHROPIC_API_KEY` header match Anthropic's example call.

The author picked three Claude Enterprise roles for the revision:

```bash
curl -G https://api.anthropic.com/v1/organizations/invites \
    -d 'roles[]=owner' \
    -d 'roles[]=primary_owner' \
    -d 'roles[]=membership_admin' \
    -d 'limit=1000' \
    -H 'anthropic-version: 2026-10-21' \
    -H "Authorization: Bearer $ANTHROPIC_API_KEY"
```